**`ca_file` must name a mounted bundle**

`ca_file`, in full `upstream.tls.ca_file`, is the Claude Enterprise MCP tunnel proxy setting for `https://` routes whose server uses a private certificate authority (CA) that isn't in the proxy's image. Its value identifies a bundle that holds this CA and is mounted in the proxy's container.

```yaml
upstream:
  tls:
    ca_file: /path/to/mounted/bundle.pem
```

The path above is a placeholder. Any CA that the bundle already contains has to stay in it.